Players of a pub-trivia game keep tapping the screen while the host character, powered by the Claude API, prepares its next question. The solo developer has been collecting speed tips from scattered forum threads and wants a reference from Anthropic itself.

Anthropic publishes a cookbook on this subject, titled "Latency optimization on the Claude API". It is at:

https://platform.claude.com/cookbook/latency-optimization-latency-optimization

Whatever ideas she takes from it still need testing on her own game, because every workload differs. A change counts as a win only when the project's eval (its scored test tasks) shows that quality held and a measurement shows that the wait fell. She times the current setup beside each change in the same run, on the same tasks and from the same client, since latency varies with traffic load and time of day.